**I'm building a general-purpose assistant on Claude Managed Agents. Is there one "web access" switch, and should I leave it on just in case?**

There are two switches, and for this job both stay off. `web_fetch` and `web_search` are distinct tools in the `agent_toolset_20260401` toolset, and each gets its own object in the `configs` array:

```json
"configs": [
  { "name": "web_fetch", "enabled": false },
  { "name": "web_search", "enabled": false }
]
```

Set `"enabled": true` on either tool only when the agent's job, as described, needs the web. A general-purpose or open-ended job doesn't meet that test, so keep both disabled and tell the person you're building for how to switch them on. These settings go in the `POST /v1/agents` body, under the `managed-agents-2026-04-01` beta header.